The `tool_search` tool on `/v1/messages` has a split data handling status. It is eligible for zero data retention, with restrictions that apply to Covered Models, and it is not eligible under HIPAA. Tool search is a server-side tool operated by Anthropic that lets Claude find tools on demand. On each call, the tool definitions sent in the request are searched in memory, and nothing is stored once the response is complete.